Contract analysis, due diligence and litigation at law firms and Fortune 500 enterprises are the kinds of work served by a domain-specific AI platform that integrates Claude's reasoning. The company behind that platform is Harvey. In Anthropic's case study, Harvey appears as a Claude Platform customer with three other labels: industry legal, company size small, location North America.